The Drafting Notes template in brief-section-drafter, a skill in the litigation-legal plugin of Anthropic's claude-for-legal repository, carries a paragraph headed "Cite check before filing." It states that the draft's citations were generated by an AI model and have not been verified against a primary source. Reviewers are told to run every case, statute and regulation through Westlaw, CourtListener or the firm's research platform for accuracy, good-law status and subsequent history. The paragraph ends: "Fabricated or misquoted citations in filed briefs have resulted in Rule 11 sanctions."